Birdwatchers send short field notes to a species-identification app, and its developer suspects the Claude model behind it deliberates far longer than "small brown bird, streaked chest" requires. He likes the model and doesn't want to replace it. He wants it to work less hard per request.

The Claude API's effort setting does this. Effort scales how deeply the model thinks and how far it pursues tool calls, while the model itself stays the same. It is sent as `output_config.effort`:

```json
{"output_config": {"effort": "medium"}}
```

Only some Claude models expose an effort parameter, so his first step is confirming that his model is one of them. If it is, he can plan a sweep, meaning a run of the same sample requests at each effort level, scored against his eval. Lower effort trades some capability for cost, and the sweep measures how much.